At Monday's meeting, three members of Raj's growth team each bring a weekly signup figure pulled by their own personal AI, and Raj realizes the same job was done three times out of each other's sight.

Anthropic warns of this in "Building effective human-agent teams" (June 24, 2026): without clear roles, people end up running fleets of personal AIs on the side, duplicating work and fracturing the team's context. It calls metrics tracking a common case. A multiplayer agent, an AI model that works with many humans at the same time, can do the job once and let everyone see the same numbers. People keep a distinct place on such a team. Anthropic says humans often work in the same threads as the agents but hold the roles only humans can hold, so human judgment is applied to the most important decisions.